Five skills divide up the work of optimizing Etsy listings in one Claude marketplace plugin. Categories and attributes go to category-and-attributes, SEO checks to check-listing-seo, descriptions to improve-description, groups of listings to optimize-many-listings, and titles and tags to write-title-and-tags. All five are included in SEO Optimize Listing for Etsy.